**New to the Agent SDK here. Can I find out which branch or folder an old session was in, and when it started?**

Yes, when the information exists. The `SDKSessionInfo` objects that `listSessions()` returns in the TypeScript Agent SDK include several fields that may be `undefined`. `gitBranch` is the git branch at the end of the session, so it doesn't necessarily show where the session began. `cwd` is the session's working directory. `createdAt` is the creation time in milliseconds since epoch, taken from the timestamp of the first entry.

Two more fields work the same way: `firstPrompt` holds the first meaningful user prompt, and `tag` holds a user-set tag, which you assign with `tagSession()`. Because any of these can be missing, handle `undefined` for each one in your code.